**Pairing memory results with memory requests**

*Claude API memory tool: which field links my reply to the call?*

The `tool_use_id` field does. Claude (any Claude 4 or later model) requests a memory operation in a `tool_use` block that carries an `id`. Your application runs the operation against storage it controls, then returns a `tool_result` block whose `tool_use_id` repeats that `id` exactly. Given this request:

```json
{
  "type": "tool_use",
  "id": "toolu_01D5E6F7G8H9I0J1K2L3M4N5",
  "name": "memory",
  "input": {"command": "view", "path": "/memories/customer_service_guidelines.xml"}
}
```

the reply looks like this, with the operation's output in `content`:

```json
{
  "type": "tool_result",
  "tool_use_id": "toolu_01D5E6F7G8H9I0J1K2L3M4N5",
  "content": "Here's the content of /memories/customer_service_guidelines.xml with line numbers:\n     1\t<guidelines>\n..."
}
```

Confirm that the path stays inside `/memories` before running anything.